Six months after an architecture firm rolled out Claude Enterprise, its IT manager wonders what sensitive material staff have already pasted into chats or uploaded. Reading through them one by one is not realistic.

Two integrations built on the Claude Compliance API address this. For Claude Enterprise, that API exposes conversation content, including chats, uploaded files, and projects. Teleskope scans Claude Enterprise conversations and files for sensitive data already present, so a team can find and investigate exposure and enforce its data security policies. That suits her look backward. Strac uses the Compliance API to detect sensitive-data exposure, monitor usage, and generate audit-ready security insights.

Either choice begins with the Primary Owner enabling the API under Organization settings > API, followed by an access key and the vendor's setup guide. Claude Platform customers cannot get conversation content through the Compliance API.